**Delete User Profile on Google Cloud (Anthropic managed)**

Delete User Profile, a beta endpoint of the Claude API, is called on Google Cloud (Anthropic managed) through `claude.googleapis.com`. The URL contains the Google Cloud project, the `global` location and `claudeOrganization/invoke`, followed by the usual `/v1/user_profiles/` path and the profile's ID. Authentication uses an access token printed by gcloud as the bearer token. Stop sending the profile's ID first.

```bash
curl https://claude.googleapis.com/v1/projects/$ANTHROPIC_GOOGLE_CLOUD_PROJECT/locations/global/claudeOrganization/invoke/v1/user_profiles/$USER_PROFILE_ID \
    -X DELETE \
    -H 'anthropic-version: 2026-10-21' \
    -H "Authorization: Bearer $(gcloud auth application-default print-access-token)"
```